**Decision guide: client-side fallback across the three AWS routes to Claude**

Client-side fallback is the Claude SDK middleware that resends a refused request to the next model in your list. It is in beta, for the Messages API, on Amazon Bedrock, Amazon Bedrock (bedrock-runtime), and Claude Platform on AWS. The supported models differ among the three, so start from the model that you plan to call.

**Supported on all three:** Claude Fable 5.1, Fable 5, Opus 5.5, Opus 5, Sonnet 5.5, and Haiku 5.5. With one of these, the feature doesn't constrain your choice of route.

**Claude Fable 5.2, Opus 5.6, or Sonnet 5.6:** Use Amazon Bedrock (bedrock-runtime) or Claude Platform on AWS. The Amazon Bedrock list omits these three.

**Claude Mythos models:** Claude Platform on AWS lists none of them, which leaves the two Bedrock routes.

| Model | Amazon Bedrock | Amazon Bedrock (bedrock-runtime) | Claude Platform on AWS |
| --- | --- | --- | --- |
| Claude Mythos 5.2 | No | Beta | No |
| Claude Mythos 5.1 | Beta | Beta | No |
| Claude Mythos 5 | Beta | No | No |

In total, Amazon Bedrock supports eight models, bedrock-runtime supports eleven, and Claude Platform on AWS supports nine.

**If no single AWS route covers your models:** A service that needs both Claude Mythos 5.2 and Claude Mythos 5 won't find them together on any of the three. The Claude API lists both, along with the other ten models named above. So do Claude Models on Google Cloud, whether Anthropic managed or Google managed, and Microsoft Foundry (hosted on Anthropic).